**Using the Agent SDK inside a `bun build --compile` executable**

An app compiled with `bun build --compile` keeps imported files in a virtual filesystem inside the executable. To use the Claude Agent SDK for TypeScript there, take three steps: import the platform native binary as a file using `with { type: 'file' }`, copy it out of the virtual filesystem, and give the result to `options.pathToClaudeCodeExecutable`. The copying step is `extractFromBunfs(binPath)`, which arrived in release 0.3.144 under the `@anthropic-ai/claude-agent-sdk/extract` export.

```ts
import { extractFromBunfs } from '@anthropic-ai/claude-agent-sdk/extract';
import binPath from '<platform native binary>' with { type: 'file' }; // placeholder path

const extracted = extractFromBunfs(binPath);
const options = { pathToClaudeCodeExecutable: extracted };
```